Late on a Friday, a site reliability engineer named Lena is asked whether a new contractor shows up in the team's Workspace. She has a terminal open and no wish to write a program for a one-off check.

A single curl command against the Claude API answers the question. List Workspace Members, a beta organization endpoint, returns the members of one Workspace. Lena sets `WORKSPACE_ID` to the Workspace's ID and `ANTHROPIC_API_KEY` to her key, which travels as a Bearer token in the `Authorization` header:

```bash
curl https://api.anthropic.com/v1/organizations/workspaces/$WORKSPACE_ID/members \
    -H 'anthropic-version: 2026-10-21' \
    -H "Authorization: Bearer $ANTHROPIC_API_KEY"
```

She looks for the contractor's `user_id` in the `data` array of the JSON reply. The default page holds `20` items, so if `has_more` is `true` the contractor may be on a later page.